Routers and fallbacks are pieces of application code that move a Messages API conversation from one model to another while it is in progress, for example between Claude Haiku 4.5 and Claude Haiku 5.5. After such a switch, the code should continue to send the conversation's whole history. When the move is toward Claude Haiku 4.5, the API itself drops the Claude Haiku 5.5 thinking blocks (reasoning content blocks) that the older model can't read, and it does so without an error.